Preparing slides for a community call, a product manager at a market data vendor adds a page showing what her company charges for its Model Context Protocol (MCP) integration and which clients have signed up. She thinks the numbers make her use case more convincing.

That page does not belong in a meeting of the MCP Financial Services Interest Group (FSIG). Competitively sensitive or non-public business information is out of scope for the group under the MCP Antitrust Policy. The excluded categories are pricing, costs, margins, customer lists, market segmentation and competitive strategy. Her slide touches two of them directly, pricing and customer lists, so she should remove it. The technical substance of her talk still fits: FSIG collects use cases, common constraints and public examples of how existing MCP primitives can be combined within the current spec.